A developer who wants Claude to fetch a web page or execute code, without writing an execution loop, can switch the capability on in the request and read the answer that comes back. That is the common case, with two main exceptions to plan for: a paused loop, signaled by `pause_turn`, and a turn where Claude also calls a client tool that the application must run. The Claude API tools that work this way are the server tools `web_fetch`, `code_execution`, `web_search` and `tool_search`.